While reviewing a teammate's code for a travel planning app, an engineer finds the string `managed-agents-2026-04-01` attached to requests. He considers deleting it as leftover configuration. The app's agent farms out hotel comparisons to many other agents.

That string is a beta header. On Claude Platform, beta headers give access to experimental features and new model capabilities before they become part of the standard API.

This particular header is the one required for dynamic workflows, the Claude Managed Agents feature that lets an agent write a program to run many agents and combine their results. Dynamic workflows are in beta on every model, on the Claude API, Claude Platform on AWS, and Claude Models on Google Cloud (Anthropic managed). Since the hotel comparison depends on that feature, the engineer should leave the header in place.